When a team using Claude on Amazon Bedrock needs AWS's documentation about pricing, the place to go is the AWS documentation site at docs.aws.amazon.com. The full link is https://docs.aws.amazon.com/bedrock/latest/userguide/bedrock-pricing.html, and the document there is the Bedrock pricing guide. Developers calling Claude through the `InvokeModel` or `Converse` API on the `bedrock-runtime` endpoint can consult it for AWS's account of Bedrock pricing.